**User-labeled decisions that came from a saved rule**

A permission decision in Claude Code telemetry can carry a user label even though a stored rule or grant settled it. This can happen in Agent SDK sessions and non-interactive `-p` runs, where such matches aren't always reported as `"config"`. A deny rule in personal settings may surface as `"user_reject"`, an allow rule there as `"user_permanent"`, and a session grant as `"user_temporary"`. These values appear in the `source` attribute of the `claude_code.tool_decision` OpenTelemetry event.